To attach a user profile to a Claude API request from C#, first obtain a profile id and then set it on the request. The id comes back from `client.UserProfiles.Create(...)`, and existing profiles are available through `client.UserProfiles.Retrieve(id)` or `client.UserProfiles.List()`. Requests stay on the regular `client.Messages.*` path, because the Anthropic C# SDK treats this feature as non-beta. The property on `MessageCreateParams` that carries the id is named `UserProfileID`.